At least 4 GB should be free, counting memory and page file together, at the moment Claude's virtual machine starts on a Windows device running Claude Desktop on third-party (3P). A device that falls short has two remedies: enlarge the page file or close other apps. The tool that flags the shortfall with a warning is the readiness check, a standalone program that needs no installation or sign-in.